Why might spending continue in a Claude Platform default workspace after its monthly cap is set? Some usage might not be counted or stopped by that cap. This covers Claude Managed Agents sessions and Claude Console activity such as playground. It also covers Claude Code or Claude Desktop use when a member signs in through a Claude Console account and works in the default workspace. The limit that does apply to every one of these is the organization's spend limit.